**Where `role_actor` appears in a Managed Agents response**

An object with `"type": "role_actor"` turns up in the sample reply to archiving a Claude Managed Agents agent on Amazon Bedrock. It points to an AWS IAM role in two ways: by an `arn`, shown as `arn:aws:iam::111122223333:role/ExampleRole`, and by a `role_id`, shown as `AROAEXAMPLEID`. In the `BetaManagedAgentsBedrockAgent` example from the beta Archive Agent endpoint, this object is the value of `created_by`.